**When is deleting a user profile on Claude Platform appropriate, and is the sequence always the same?**

Delete one when the end customer closes their account or asks you to erase their data. The sequence depends on whether they remain your customer.

- **Leaving:** remove the profile's ID from their requests first, and delete the profile second.
- **Staying after an erasure request:** create a new user profile, switch their requests over to the new ID, and delete the old profile last. If you offer this customer zero data retention (ZDR), check the rules for replacing a user profile before you start.

If the profile is attached to a workspace, plan for that before you switch IDs or delete, because the delete returns a `400` until the workspace is archived. A delete can't be undone.